**The `Added ...` line from `claude mcp add`**

`Added ...` is the line that Claude Code prints when `claude mcp add` or `claude mcp add-json` succeeds. It confirms that the configuration for the MCP (Model Context Protocol) server was written. Whether Claude Code actually connected is a separate question, answered by this command:

```bash
claude mcp get <name>
```

When something goes wrong while writing the configuration, the output is a `was not saved` message or a `may not have been saved` message in place of the `Added ...` line.